At a game studio, platform lead Deshawn posted a wiki note asking each engineer to add a line to their shell profile so that Claude Code would stop reporting usage to Anthropic. New hires miss the note, and a rebuilt laptop loses the line.

Claude Code's managed settings remove that dependence on individual shells. These are settings an organization deploys to its developers, and Claude Code applies them above user, project and local values. Deshawn delivers `DISABLE_TELEMETRY` with the value `"1"` inside their `env` block.

The delivery route matters. Server-managed settings, which come from the claude.ai console or a gateway, don't reach sessions that skip them, and those sessions can keep sending telemetry. To turn telemetry off on the engineers' machines, Deshawn also ships the variable through MDM (device management tooling) or in a `managed-settings.json` file.